A bakery chain's ordering assistant has a cURL smoke test that first ran with a long-term IAM user key. The team is now moving it to a CI job that assumes an IAM role, and someone asks whether the headers need to change for Claude Platform on AWS.

They do. Temporary AWS credentials, such as those from IAM roles, SSO or STS, require the `x-amz-security-token` header on cURL requests. Long-term IAM user credentials should omit that header. The old version of the test correctly left it out, and the role-based version must add it.

The application code needs no such edit. The Claude Platform on AWS SDK clients (in beta), such as `AnthropicAWS` in Python, handle this header automatically based on the source of the credentials.